**On the Managed Agents agent toolset builder in Java I see both `defaultConfig` and `addConfig`. What's each for?**

`defaultConfig` sets the toolset's defaults, such as its permission policy, and `addConfig` configures an individual tool. For Claude Managed Agents (beta), this snippet applies the auto policy as the default and disables web fetch and web search:

```java
.addTool(BetaManagedAgentsAgentToolset20260401Params.builder()
    .defaultConfig(BetaManagedAgentsAgentToolsetDefaultConfigParams.builder()
        .permissionPolicy(BetaManagedAgentsAutoPolicy.builder().build())
        .build())
    .addConfig(BetaManagedAgentsWebFetchToolConfigParams.builder().enabled(false).build())
    .addConfig(BetaManagedAgentsWebSearchToolConfigParams.builder().enabled(false).build())
    .build())
```

The `addTool` call sits on `AgentCreateParams.builder()`. Each web tool has its own config class, so turning both off takes two `addConfig` calls. Set `enabled` to true on `web_fetch` or `web_search` only when the job as described needs the web; a general-purpose or open-ended job keeps them off.